Before reorganizing her team's setup, Mei, an engineering manager at a travel startup, wants to know which service accounts act as administrators in the production workspace. A bare list of IDs would not answer that, and she expects to need a second lookup for every account.

One listing covers it. In the Claude API's beta List Service Account Workspace Members endpoint, `GET /v1/organizations/workspaces/{workspace_id}/service_accounts`, every entry includes `workspace_role`, the role that the service account holds in that workspace. An administrator entry contains, among its other fields:

```json
{
  "service_account_id": "service_account_id",
  "workspace_role": "workspace_admin"
}
```

Mei reads the `data` array and keeps the entries whose `workspace_role` is `workspace_admin`. She calls the endpoint with an OAuth access token scoped `org:admin`; Admin API keys are not accepted.